# How to fetch an organization's plugin marketplaces with curl

Plugin marketplaces are the containers that Plugins live in. These steps call List Plugin Marketplaces in the Claude API's Plugins API, which serves Claude Enterprise organizations only. It is unavailable to Claude Platform (Claude Console) organizations and to organizations with HIPAA readiness enabled.

**1. Pick a credential.** An Admin API key works if it has the `read:plugins` scope or the `read:org_audit` scope. A Compliance Access Key works with the `read:compliance_org_data` scope, which is accepted only while the Compliance API is enabled.

**2. Set the headers.** The beta header `anthropic-beta: ce-plugins-2026-09-01` is accepted and optional. A request that leaves it out has to carry `anthropic-version`, as this one does:

```bash
curl "https://api.anthropic.com/v1/organizations/plugin_marketplaces?limit=100" \
    -H 'anthropic-version: 2026-10-21' \
    -H "Authorization: Bearer $ANTHROPIC_API_KEY"
```

**3. Choose a page size.** Without `limit`, a page holds 20 items. Any value from 1 to 1000 is allowed.

**4. Follow the pagination token.** The response has a `data` array and a `next_page` field, which is a string or null. When it is a string, send it back as the `page` query parameter, whose maximum length is 2048:

```bash
curl "https://api.anthropic.com/v1/organizations/plugin_marketplaces?limit=100&page=page_MjAyNi0wOS0xNlQxNDowNTowOVo" \
    -H 'anthropic-version: 2026-10-21' \
    -H "Authorization: Bearer $ANTHROPIC_API_KEY"
```

**5. Watch the request rate.** The limit is 300 requests per minute, and all Plugins API `GET` and validation requests draw on it together. It is counted for the organization in which the key was created, or for the parent organization when the key has no organization of its own. A larger `limit` reads the same marketplaces in fewer requests.